**Connecting Claude Code to an IDE from an external terminal**

Started in a VS Code or JetBrains terminal, or with the `--ide` flag, Claude Code connects to the IDE without extra configuration. Started from an external terminal without that flag, it doesn't connect automatically by default. To get the automatic connection to a running IDE there too, add a Boolean to `~/.claude.json`, the global config file. The key is `autoConnectIde`, it defaults to `false`, and `settings.json` ignores it:

```json
{"autoConnectIde": true}
```